**Model review can shrink findings but not grow them**

Once deterministic code has flagged a claim pattern, model review can move in only one direction: a finding may be dropped or lowered, with a reason an auditor can read, while its dollar amount stays fixed and no new finding is created. Narrative text is labelled as model output, stands apart, and contains no figure that the detection code did not calculate. In Anthropic's fraud-detection skill (anthropics/healthcare repository), the first rule governs the Adjudicate stage and the second governs the Synthesize stage.